Novelists use a plotting assistant built on Claude Fable 5.1 to work out thrillers. The developer wants a plan for any request that gets declined, and his current workaround scans replies for apologetic phrases, then shows the writer a dead-end error message.

Claude Platform covers this case under refusals and fallback. The name has two halves. Refusals here means classifier refusals, and handling them is the first job. Fallback is the second job: retrying the request on another Claude model.

That pairing matches what the plotting assistant lacks. In place of guessing from the wording of a reply and then stopping, the developer follows refusals and fallback to handle the classifier refusal and sends the writer's request to a different Claude model, such as Claude Opus 5.6, for another attempt.